**Getting a new hire set up the way the team works**

A new engineer starts on Monday, and Hannah, the tech lead, is staring at an empty document titled "How we use Claude Code." Her real habits are already recorded in her usage history, and the `/team-onboarding` command turns them into a guide.

When she runs it, Claude analyzes her sessions, commands and MCP server usage from the past 30 days. The output is a markdown guide, which the teammate pastes as a first message in Claude Code to get set up quickly.

Hannah's company subscribes to claude.ai on a Team plan, so the command can also return a share link that teammates open directly in Claude Code. That link option is for claude.ai subscribers on Team and Enterprise plans.